**My Claude Tag channel response has a source that is just `{"type": "slack_default"}`. Where's the ID? Is the payload truncated?**

Nothing is missing. In the beta Claude Tag API, a Slack channel object has a `sources` field that names the settings level each setting's value comes from. A source of `type: "slack_default"`, the `BetaClaudeTagSlackDefaultSettingSource` object, means the value comes from the organization's Slack defaults. Those defaults have no identifier, so `type` is the only field:

```json
{ "type": "slack_default" }
```

Some other source types do carry an identifier: `slack_channel` has a `slack_channel_id` starting with `slch_`, and `slack_workspace` has a `slack_workspace_id` starting with `slws_`. Code that parses `sources` should not expect an ID field when the type is `slack_default`.